Content that someone can overwrite while its address stays put, such as a shared file still being edited, is a risk in Claude API conversations on models with preserved thinking. For URL files the API's comparison rests on the fetched bytes, and a change to earlier conversation content can make later thinking invalid. Decide how to send such a file before the conversation begins. Starting with the very first request, supply it as base64 or reference it with a `file_id`.